For a long time, the token setup for a news site's summarization service was tied to one workspace, and nobody checked who belonged there. Now Bongani wants to open it to every workspace and asks what else needs preparing.

Membership does. The setup is a Claude API federation rule, which mints an OAuth access token for a target service account, scoped to a single workspace where the rule is enabled. For rules enabled via `workspace_ids` or `applies_to_all_workspaces`, the target service account must be a member of that workspace. It is implicitly a member of the default workspace. Rules carrying only the legacy `workspace_id` binding, like Bongani's, do not enforce this.

Before sending `{"applies_to_all_workspaces": true}` to `POST /v1/organizations/federation_rules/{federation_rule_id}` with an `org:admin` OAuth token, he confirms that the service account belongs to each non-default workspace it will request tokens for.